# Connectors in the Beta Organization API: Endpoints and Objects

The beta Organization API on the Claude Platform exposes an organization's Connectors through paths under `/v1/organizations/connectors`. Three GET endpoints read them at different levels of detail.

```
GET /v1/organizations/connectors
GET /v1/organizations/connectors/{connector_id}
GET /v1/organizations/connectors/{connector_id}/rbac_roles
```

The first, List Connectors, returns the organization's Connectors and places the most recently added one at the top. Get Connector, the second, takes a `connector_id` in the path and retrieves that single Connector. The third is List Connector RBAC Roles, which looks at one Connector and reports what each of the organization's RBAC (role-based access control) Roles grants for it.

Two objects in the API describe things that surround a Connector. `BetaConnectorToolPolicy` is a ceiling that an owner sets for one tool: it is the most that members may allow for that tool. A policy entry keyed `*` acts as the fallback, applying to any tool that has no entry of its own.

`BetaDirectoryConnector` represents a connector's listing in the connector directory. It is embedded for identification in three cases: to identify a Connector Request, to identify a Connector Request Block, or to identify the listing that a Connector was added from. The listing is not a resource of this API. An organization's Connector and the directory listing behind it are therefore separate things, and the Get Connector endpoint retrieves the former.